The supervisor review queue in Anthropic's legal-clinic plugin logs every action a professor takes on student work. Its skill, `supervisor-review-queue`, treats approval logs as clinic records. They document that a licensed attorney, solicitor, barrister, or other authorised legal professional in the clinic's jurisdiction reviewed the student work before it went to a client or court. The skill states that this record matters both for the clinic's own compliance and for student evaluation.